**My stream goes quiet after a tool search call. Is it waiting for me?**

*I'm new to this. With the Claude API's tool search tool, my stream stops for a bit once the search pattern arrives. I assumed I had to run the search and send results back.*

You don't. The built-in tool search tool is server-side, and the pause is the search running. When it finishes, a `content_block_start` event delivers a `tool_search_tool_result` block. Its `content` is a `tool_search_tool_search_result`, and the `tool_references` array names the tools that were found:

```sse
event: content_block_start
data: {"type": "content_block_start", "index": 2, "content_block": {"type": "tool_search_tool_result", "tool_use_id": "srvtoolu_xyz789", "content": {"type": "tool_search_tool_search_result", "tool_references": [{"type": "tool_reference", "tool_name": "get_weather"}]}}}
```

Keep reading the stream, because Claude then continues with the discovered tools, `get_weather` in this example. Never send a `tool_result` for the `srvtoolu_...` ID, since the API rejects that request.